**I only know my treasury wallets by their nicknames. How does the TRES commit skill refresh balances for just two of them?**

The second illustrative example in the `tres-data-collection-commit` skill, from the TRES Finance plugin in anthropics/claude-plugins-community, handles that request. The user picks balances only and names Treasury Hot and Treasury Cold. Claude queries `internalAccount` to resolve the two names, then lists each wallet with its address and chain in the confirmation summary:

```
- Treasury Hot (0x1887...3Cdd, ETHEREUM)
- Treasury Cold (0x89Ba...92a8, ETHEREUM)
```

When the user replies "Go.", Claude starts the commit (the Tres Finance data collection run), scoped to those wallets:

```
triggerCommit(balancesOnly: true, internalAccountIds: [...])
```